**Q: My understanding is that Anthropic's Investment Banking Plugin only makes slides. Is that all it does?**

No, slides are just one of three feature groups. The Investment Banking Plugin in Anthropic's anthropics/financial-services repository organizes its features this way:

- **Deal Materials** covers CIMs (Confidential Information Memorandums), teasers, process letters, and buyer lists.
- **Presentations** covers strip profiles, which are company profiles for pitch books, and pitch decks with branded templates.
- **Transaction Support** covers merger models, deal tracking, and data packs.

So beyond the Presentations group, the plugin also drafts deal documents such as a CIM or a process letter, and it supports a transaction through modeling, tracking, and data packs.